**Background agent upgrades and Ctrl+X in Claude Code 2.1.206**

Background agents changed how they upgrade in Claude Code 2.1.206 (July 9, 2026): they began moving to a new version in the background right after a Claude Code update, instead of going through a slow stale-session upgrade when the user attached. Ctrl+X in the agents view also changed in that release, permanently removing a completed session. Sessions stopped rendering twice, and deleted background jobs stayed deleted.